Prompt cost in a Claude-powered app depends on the extra actions a prompt triggers, and much less on how long the prompt is. In one measured decomposition on a benchmark eval, a single additional tool round added roughly a third of the per-case cost. Text that made the prompt longer without causing any action was nearly free, on the condition that it was cached. These figures show the expected shape of results, and they should be re-measured on the app's own eval.